**Do I need to save the bearer token I get back after a Claude login to identify the user?**

*With other providers, I've kept the access token around.*

Sign-in doesn't need it. The token endpoint for Sign in with Claude, a Beta Service, answers a code exchange with five fields, as in this example response:

```json
{
  "access_token": "EXAMPLE_ACCESS_TOKEN",
  "token_type": "Bearer",
  "expires_in": 3600,
  "id_token": "EXAMPLE_ID_TOKEN",
  "scope": "openid email"
}
```

The field that identifies the person is `id_token`, a JWT that Anthropic signs and that holds claims, meaning facts about your user. Read it from the response and leave `access_token` aside. Don't use any claim yet, though: first verify the signature and confirm `iss`, `aud`, `exp` and `nonce`.